`/v1/organizations/plugins/{plugin_id}/versions` is a single path in the Claude Enterprise Plugins API that supports two methods, each tied to a different scope on the Enterprise Admin API key. `GET` requires `read:plugins` and lists the plugin's version history. `POST` requires `write:plugins`, uploads a new version, and responds with the version it created. The Plugins API is offered to Claude Enterprise organizations only, not to Claude Platform (Claude Console) organizations or organizations with HIPAA readiness enabled.